**Can `ant beta:sessions connect` start with everything expanded?**

*I debug tool calls in Managed Agents sessions all day and want to see their arguments and results from the first moment.*

Launch it with `--verbose`, or the short form `-v`:

```sh
ant beta:sessions connect <session-id> --verbose
ant beta:sessions connect <session-id> -v
```

Either flag opens the terminal view with its detail already showing. The detail consists of tool inputs and results, token usage, and status events. While attached, Ctrl+O is the toggle for the same information. Press it to expand a view you started without the flag, or to collapse the detail again when you only want to follow the conversation.